Anil, a release manager, relies on a script that vets shell commands on a deployment server his team uses through Claude Desktop SSH sessions. He worries about the day the script itself breaks, perhaps after a program it calls is removed, and he wants the command stopped in that case.

The script runs as a Claude Code command hook defined in the server's managed settings. To block the action when the hook itself fails, he adds `"onFailure": "block"` beside `"command"` in the hook definition:

```json
{
  "type": "command",
  "command": "/opt/claude-hooks/scripts/guard.sh",
  "onFailure": "block"
}
```

He makes this change after the ordinary blocking test has passed, and then tests the new setting as well. It covers failures of the hook, but the hook still runs under each user's own login, so a user can get around it.